With a key limited to its upholstery division, a furniture maker's developer sees a handful of personal preference changes. A colleague holding the group-wide key sees others, and the two suspect that records are being lost.

Nothing is lost. In the Activity Feed of Claude's Compliance API, `claude_user_settings_updated` marks a change to personal settings and comes in two forms. When `organization_id` is `null`, the activity belongs to the member's account: it is recorded only for members on a domain the parent organization has verified, and only a parent organization key returns it. When `organization_id` has a value, the activity belongs to that organization, and those account-level rules do not apply. The type alone therefore does not say which rules hold. Code that compares the two views should check `organization_id` on each record first.